**I'm new to this and mostly want to look at spending by category. What tools does the Copilot Money connector have for that when it's added to Claude?**

The Copilot Money connector lists five tools for spending categories. Three have the plural form in their names: `get-categories`, `get-categories-aggregated-key-metrics`, and `get-categories-monthly-spent`. Two use the singular: `get-category-key-metrics` and `get-category-monthly-spent`. The plural and singular names look similar, so it helps to read them closely. Because the connector is currently read-only, these tools let Claude view category data from your Copilot Money account but not edit the categories.